**`status.draining.removal_started`**

`status.draining.removal_started` is a read-only boolean on the `anthropic_beta_external_storage` resource of the Anthropic Terraform provider. It is true once a delete has started removing the storage, and that removal can't be undone. From then on the storage can't be attached, and another delete finishes the removal. On `draining` storage, even a delete that the API refuses can start this removal.